**Q: I do product work in Cowork, and someone mentioned an Anthropic skill that makes sense of user research. What is it called, and how do I start it?**

The skill is synthesize-research, part of the product-management plugin in Anthropic's GitHub repository anthropics/knowledge-work-plugins. It takes user research from interviews, surveys and feedback and synthesizes it into structured insights and recommendations. The plugin is primarily designed for Cowork, Anthropic's agentic desktop application, and it also works in Claude Code.

You invoke it as a slash command:

```
/synthesize-research $ARGUMENTS
```

The argument is your research topic or question, which the skill's argument hint gives as `<research topic or question>`.